# Code Review: Speculative Prompt Caching in a Code Q&A Tool (Python, `AsyncAnthropic`)

The change under review adds speculative prompt caching, the Claude Cookbook pattern (published May 15, 2025) that cuts time-to-first-token by warming the prompt cache in parallel with the user's typing. The tool calls `claude-sonnet-5-5` through the Claude API. `sample_one_token` sends a `max_tokens=1` request, and `initial_message` holds the cached code base.

```python
cache_task = asyncio.create_task(sample_one_token(client, [initial_message]))
# ... user types; cached_message = copy of initial_message plus the question
start_time = time.time()
async with client.messages.stream(
    messages=[cached_message], model="claude-sonnet-5-5", max_tokens=4096
) as stream:
    response = await stream.get_final_message()
ttft = time.time() - start_time
```

**Approach: approved.** The code base is around 150k tokens and is queried repeatedly, which matches where the pattern is most effective: contexts above 1000 tokens reused across queries. `asyncio.create_task` correctly runs warming in the background, hiding cache creation behind the typing.

**Missing await.** Nothing ensures warming has finished when the real request is sent. After the user submits, add:

```python
await cache_task
```

**Wrong metric.** `ttft` is computed after the final message, so it records total time. Capture the first non-empty text, then fetch the final message for usage figures:

```python
    async for text in stream.text_stream:
        if text.strip():
            ttft = time.time() - start_time
            break
    response = await stream.get_final_message()
```

**Benchmark runs can share a cache.** `initial_message` is identical on every run. Include a timestamp, such as `datetime.datetime.now().strftime("%Y-%m-%d %H:%M:%S")`, in the cached text to prevent unwanted cache sharing between runs or sessions.